**Q: Can someone show the shape of `policy_attestations`? I'm creating a customer record for Enterprise Frontier Safeguards on Amazon Bedrock with the Python SDK.**

The record is a user profile, which identifies your end customer to Anthropic. Creating it is also where you attest that the customer appears on the Enterprise Frontier Safeguards (EFS) eligibility list. The key in `policy_attestations` is the policy name, and the value has `type` set to `"list"` plus the `elst_` ID of the list you checked. The call is in beta and takes `platform-efs-attestation-2026-11-05` in `betas`:

```python
import anthropic

client = anthropic.Anthropic()

profile = client.beta.user_profiles.create(
    name="Example Co",
    policy_attestations={
        "efs_edc_20261119": {
            "type": "list",
            "eligibility_list_id": "elst_011CZkZEw1jJdr7oATSiWoB2",
        },
    },
    betas=["platform-efs-attestation-2026-11-05"],
)

print(profile.id)
```

Substitute your own list ID, and store the returned profile ID, which begins with `uprof_`.